**Turning on the Mantle endpoint in Claude Code**

Once AWS credentials are in place, pointing Claude Code at Mantle (Amazon Bedrock's endpoint for Claude models in the native Anthropic API shape) takes two environment variables: one names the AWS region and the other switches Mantle on. The region goes in `AWS_REGION`, and the switch is `CLAUDE_CODE_USE_MANTLE`. A PowerShell user writes:

```powershell
$env:CLAUDE_CODE_USE_MANTLE = "1"
$env:AWS_REGION = "us-east-1"
```

The Bash or Zsh equivalent is:

```bash
export CLAUDE_CODE_USE_MANTLE=1
export AWS_REGION=us-east-1
```